**My evals call the same agent ID in Claude Managed Agents each week, yet the agent's configuration keeps drifting between runs. I thought an ID meant a fixed config?**

An ID alone does not fix the configuration. The string shorthand (`agent="agent_abc123"`), or an agent object without `version`, resolves to whichever version is latest at the moment the session is created. Any update between your runs therefore reaches the next session. For reproducible runs, pin a known-good version explicitly. In the Python SDK:

```python
session = client.beta.sessions.create(
    agent={"type": "agent", "id": "agent_abc123", "version": 3},
    environment_id=environment_id,
)
```

Agent versions are immutable, so each session created this way uses the configuration stored as version 3, whatever updates come later.